Individual records of failed Inference hooks requests appear in a Claude Enterprise organization's Activity Feed under one configuration alone: **Enforce verdicts** on, with **Mode** set to **Allow the request**. **Shadow mode** and **Block the request** produce none. Each record explains why the request proceeded uninspected. A timeout at the AI security server is `endpoint_timeout`, any other trouble calling that server is `endpoint_error`, and a fault on Anthropic's side is `internal_error`.